Scheduling a callback on a Zoom Contact Center queue shares its OAuth scope with creating queues, singly or in a batch from a template; the Zoom plugin's granular scopes reference puts all three under `contact_center:write:queue:admin`. Checking a queue's scheduled callbacks availability, listing queue templates and fetching one queue are grouped under `contact_center:read:queue:admin`. An app that wants the list of queues itself needs a third scope, `contact_center:read:list_queues:admin`.